**Trying again after pulling a plugin out of review**

Developers who pulled a never-published plugin out of review for Anthropic's directory can try again later. The way back is to submit once more through the developer portal at claude.ai/directory/manage, giving the GitHub repository and plugin path used the first time. When both match, the portal reopens the submission that was taken back with **Withdraw submission**. Keep in mind that the withdrawn submission counts toward the limit of 10 submissions per 24 hours.